**A /brand-review session, in order**

This sequence follows one use of the brand-review skill from Anthropic's marketing plugin, which is published in the knowledge-work-plugins repository.

**1. The request.** The user runs `/brand-review` and supplies content, which can be pasted text, a file path or knowledge base reference, a URL to a published page, or several pieces for batch review.

**2. The guidelines.** A brand style guide configured in local settings is used automatically. If none is configured, Claude asks for one and otherwise does a general review for clarity, consistency and professionalism.

**3. The report opens.** The Summary comes first. It assesses overall how well the content aligns with brand standards (or its general quality), then spends 1-2 sentences on the biggest strengths and 1-2 sentences on the most important improvements.

**4. The report continues.** Three more parts follow the Summary: Detailed Findings, Revised Sections and Legal/Compliance Flags. These four parts make up the whole format in which the skill tells Claude to present a review.

**5. The closing question.** After the review, Claude is told to ask "Would you like me to:" and offer four choices:

- "Revise the full content with these suggestions applied?"
- "Focus on fixing just the high-severity issues?"
- "Review additional content against the same guidelines?"
- "Help you document your brand voice for future reviews?"